Grouping the Claude Enterprise Compliance API's listed remote sessions by claude.ai project means handling two ID prefixes and an ambiguous empty value. Project IDs begin with `claude_proj_`, except in the new projects experience, where they begin with `chan_`. A `null` can indicate a session outside any project, or one left behind after its project in the new projects experience was deleted. All of these cases are read from the session's `claude_project_id` field.